Turning a company's context into answers and action is the purpose that one partner product in the Claude Marketplace states for itself. The work is split between an assistant for employees, called Glean Assistant, and agents that carry out tasks, called Glean Agents. The product that contains both is Glean, which the marketplace listing describes as a context platform for enterprise AI that is powered by Claude.